When a Claude Code plugin's hooks don't run, or one blocks an action, the place where the evidence appears tells you which problem you have. No error anywhere, with the hook still not running, means it loaded but doesn't fire. A blocking error or a `<hook name> hook failed` notice in the transcript means the hooks did load. A load failure is reported in the **Errors** tab, which you reach by typing `/plugin` in a session.